`maxAgeMs` is the time floor that bounds replay in the Model Context Protocol (MCP) Events extension (SEP-3415, created 2026-10-05), and it is the only replay bound. No count bound such as "the newest N" exists. A time-anchored start was chosen because replayable systems share it as a primitive: Kinesis has `AT_TIMESTAMP`, JetStream has `by_start_time` and Kafka has `offsetsForTimes`. A count-bounded subscribe would require a backward seek that many upstreams cannot do cheaply, and it is ambiguous about which end it counts from.